"Failure modes to pre-plan" is a list in "Native Video SDK Multi-Platform Delivery", the Zoom plugin's guide to shipping a Zoom Video SDK product on Android, iOS, macOS, and Unity. It names four risks to prepare for in advance:

- A feature mismatch between wrapper and native SDKs, especially with Unity.
- Drift in event naming across SDK versions.
- Token claim changes that break only one platform.
- Permission or regression differences per OS release.

The Zoom plugin is a partner-built Claude plugin in Anthropic's knowledge-work-plugins repository.